Suppose a team needs a planner, a quiz or a task tracker that everyone can open and use together. Describing that page to Claude gets a working first version, shown next to the chat where it was requested. Because the page has a link of its own, it can be passed to teammates for shared work. An interactive page that Claude creates this way, starting from nothing but the request, is called a custom artifact.